**Q: Could I use the agent-sdk-workshop to prototype something for recruiting and people operations? I'm not sure how the components would line up with the tasks.**

You can, in the Freeform breakout, the blank-canvas exercise of Anthropic's agent-sdk-workshop. An HR or people-ops agent is among its suggested ideas, and it pairs three components with three jobs:

- `knowledge` for policy docs
- `schedule` for interview coordination
- `memory` for candidate history

None of these is switched on for you, because Freeform's `config.py` starts as commented-out stubs and an empty system prompt. Begin with one tool category and a three-sentence prompt, run `./workshop breakout freeform` from the repo root, and bring in the remaining components one at a time.